**Q: To hand a list of file paths to a saved workflow in the TypeScript Agent SDK, I need to `JSON.stringify` it first, right? The typings show an object map.**

Don't stringify it. The `args` field of the `Workflow` tool (Agent SDK v0.3.149 and later) accepts any JSON value, even though the published typings render it as an object map. Arrays and objects must go in as actual JSON values, not as a JSON-encoded string.

```json
{
  "name": "review-files",
  "args": ["src/app.ts", "src/db.ts"]
}
```

The script sees the value as the global `args`. This is how named workflows get parameters, such as a research question or a list of file paths.